Two user counts appear in Anthropic's case study of one Claude customer: "50 million+ users" in the headline and summary, and "more than 40 million users" in the later discussion of outcomes. Both refer to Replit, the agentic software creation platform whose Claude-powered AI agent lets people build applications in natural language without coding skills. The 50 million figure is the one the case study leads with and credits to the agent.